Priya built a Claude Code plugin that gives Claude tools for her company's inventory database. It works for the engineers in their terminals, but the operations staff who chat on claude.ai never see the tools.

The cause is how the plugin declares its MCP server, the component that gives Claude tools from an external system. Her `.mcp.json` launches a local stdio server:

```json
{
  "mcpServers": {
    "db": {
      "command": "node",
      "args": ["${CLAUDE_PLUGIN_ROOT}/server.js"]
    }
  }
}
```

A server like this runs in Claude Code and in a Cowork session running on the user's own machine in the Claude Desktop app. It does not run on claude.ai. To include the operations staff, Priya should reference a remote server by its `https://` URL. Both claude.ai and Cowork then offer that remote server to the user as a connector.